**Q: Any advice on naming and grouping the commands in a Claude Code plugin? I was about to call two of them `test` and `run`.**

Those are the two names that the plugin-dev command-development skill gives as examples of generic names to avoid. Its naming conventions are to use descriptive action names, avoid generic ones such as test or run, consider a plugin-specific prefix, and use hyphens for multi-word names.

For grouping, plugin commands carry a namespace, a label such as `(plugin:plugin-name:utils)` for a file in `commands/utils/`. The skill credits namespaces with grouping commands logically, showing in `/help` output, avoiding name conflicts and organizing related commands.